A freelance engineering consultant has her client's design options in a spreadsheet and no access to the client's CAD files. The template she is filling in asks about a starting model and a CAD system, and she wonders whether she may leave those blank.

The template is the variant manifest of Anthropic's claude-for-manufacturing plugin, the table of design variants read by the `trade-study-report` skill. Four of its header fields are optional. `base_model` is an object or null, and it is null for a hand-authored manifest. `cad_backend` takes `fusion` or `none`, or is null. `parametric_check`, the record of which parameters drive the model, is an object or null. `generated_at` is a timestamp with zone, or null.

The contract requires every CAD-specific field to be optional so that a person can write a manifest by hand. When a generation time is given, it looks like this:

```yaml
generated_at: 2026-09-08T10:22:00-04:00
```